**Q: Some of the project IDs I get from the Claude Compliance API start with `claude_proj_` and others start with `chan_`. I figured I could branch on the prefix to work out what type of project each one is. Is that the intended approach?**

No. A project's `id` in the Claude Compliance API is opaque, which means your code should not read meaning out of its parts. More than one prefix is in use, `claude_proj_` and `chan_`, and identifiers should be compared as whole strings. To learn a project's kind, read the boolean field `is_coordinated` from the project's details. When it is true, the project's conversations are remote sessions, and when it is false, they are chats. Branch on that field and keep the `id` intact for matching.